Attaching an Excel workbook in Claude Desktop used to end in a refusal. That stopped on 2026-08-25, when .xlsx and .xls spreadsheets started to be attached as text. The same update covered older Word documents: a .doc file was now opened like a .docx file. Both additions shipped in Claude Desktop v1.37937.0, so that is the version to look for when either file type is needed.